**When identical JSON isn't identical content**

A Claude Fable 5.2 conversation opens with a price sheet supplied by URL, and someone updates the sheet overnight. The next request repeats the history exactly, yet thinking blocks after that message can now be invalid. Here the API compares the file it retrieved, not the address in the request. On the Claude API, a tool list retrieved from an MCP server is treated likewise. Outside these fetched items, the prefix check on models with preserved thinking uses what you sent as its basis, not what Claude read.